**`order_by=created_at`: three times to run the full listing**

`order_by=created_at` is the default order of the Claude Compliance API remote session list (Claude Enterprise), and a full listing in it complements `updated_at` polling. Run it once before the first poll, once after a break of more than 30 days, and from time to time. Status changes and deletions don't advance `updated_at`, so polls don't report them. In rare cases, activity time is recorded late or never, and the poll misses that activity without an error. Transcript fetches don't depend on that time.